**Fetching a session's SIP URI in the Zoom Video SDK API is just a GET, isn't it? The operation name even starts with "Get."**

The name is misleading on that point, because the request is a POST. The operation is summarized as "Get a session SIP URI with passcode" and its operation ID is `GetASessionSIPURIWithPasscode`, but the HTTP method is POST rather than GET:

```
POST /videosdk/sessions/{sessionId}/sip_dialing
```

It is one of the Sessions operations in the Zoom Video SDK API, and the inventory in the partner-built Zoom plugin for Claude lists POST as the only method for that path.